**Q: I evaluate vendors for a multinational. What did Thomson Reuters' technology chief say he gets from Claude Enterprise?**

In an interview with Anthropic, Thomson Reuters CTO Joel Hron said the company had been "strong believers in Claude Enterprise." His reason: "It gives us the security posture, administrative controls, and reliability you need in a global enterprise environment." When the conversation turned to trust, IP protection and accuracy, he named three areas where Claude Enterprise gave Thomson Reuters confidence: data isolation, security controls and administrative oversight. These points are Hron's assessment, drawn from his company's internal use of the product.